**How to check a Claude Managed Agent against the security guide**

Claude Managed Agents (beta) has a guide titled "Secure your Managed Agents deployment". The `claude-api` skill bundled with Claude Code can compare an existing agent's settings with that guide through its `managed-agents-secure` subcommand.

1. **Update Claude Code.** The subcommand needs a current version, and this command upgrades it:

   ```bash
   claude update
   ```

2. **Set up the `ant` CLI.** The skill reads the agent through this command-line tool, so configure it for the workspace that holds the agent before you start. The CLI quickstart shows how.

3. **Invoke the subcommand** in Claude Code, optionally followed by the agent's ID. Without an ID, you will be prompted for one.

   ```text
   /claude-api managed-agents-secure
   ```

4. **Decide about the local file search.** By default the skill looks through the files in the current folder for text resembling a secret key, and it lists just the names of files that match. Ask it not to search if you want that part skipped.

5. **Let it read.** The skill fetches the guide first. Next it reads the agent, the agent's recent sessions and scheduled deployments, and the environments and vaults that those use.

6. **Act on the report.** Nothing has been modified, so any changes remain to be made. You receive a list of settings to change, each paired with its recommended value, along with questions that only you can answer and a note on what went unread.